**Is `setup.skip` a permanent setting or a toggle?**

*Argo CD, our own CA, Claude Enterprise MCP tunnel stack. A teammate says to set it once and forget it.*

Treat it as a setting with a resting value and four exceptions. The chart value `setup.skip` controls whether a full sync runs the setup component, which stores the tunnel's certificates in a Secret. Once the first sync is done, set `setup.skip: true` in your chart values and sync again. Leave it there for normal operation.

Flip it to `false` for exactly one full sync, then return it to `true`, when:

- you have a new CA
- you deploy to a new cluster
- the Secret that the setup component created is lost
- the tunnel ID or domain is new